**Outside access or packaged skills: which to add in Claude for Government**

When an agency on Claude for Government wants Claude to work with an outside service, such as Microsoft 365 or one of the agency's internal systems, the thing to set up is a connector. If the goal is instead to hand members a bundle of skills and commands inside Claude Desktop, the administrator adds a plugin. Reaching a service is the connector's role, and packaging skills and commands is the plugin's.